Credential helpers, `url.*.insteadOf` rewrites and filter drivers are among the git settings that a Claude Code self-hosted runner doesn't fix for its `checkout` and `post-session` hooks. Git in a hook reads them from every configuration file, including those that sessions can write. A helper or filter driver named there runs as a program with the hook's privileges. The same files can change the destination of a push, even when the hook passes a URL on the command line. Self-hosted environments are in public beta on Team and Enterprise plans.